A developer of a video-captioning service put a spending limit on each agent session, yet one session's cost kept climbing after the limit was reached. She suspects that the limit was ignored.

The limit is the session budget of Claude Managed Agents (beta, header `managed-agents-2026-04-01`), and it did take effect. In a session with async tools, the cap stops new calls from running, but it lets open scripts and their open calls continue. Those scripts and calls add to the session's list cost until they end.

Approvals matter here too. A call that the application allows while the session is at the cap still runs. If her backend approves a pending captioning call after the cap is reached, that call executes. She should treat the cap as a bar on new calls and allow for the cost of work that is already open.